**I've finished weighing latency changes for our Claude API app on an eval. What goes in the comparison I give my team?**

The hand-over of a measured latency-optimization search puts the two results (fastest eligible at no more than today's cost, and fastest eligible within the cost limit), their ties and the baseline side by side. Show seconds at the chosen percentile, the second wait if you limited one, quality, cost per task and the number of full passes. Under each result, list every kept change's share, meaning what moves when it alone is removed. If the search ended before a change was removed, show that change's own measured ratio instead and label it as such.